**Troubleshooting: Anthropic can't write Sealed Safety Data to an Amazon S3 bucket**

*Applies to:* Enterprise Frontier Safeguards (EFS, beta) with customer-owned storage on Amazon S3.

*Symptom:* The S3 bucket that receives Sealed Safety Data has stopped accepting Anthropic's writes. Sealed Safety Data is the set of prompts, responses, and model reasoning that Anthropic encrypts in its own format for automated safety monitoring.

*Will requests fail?* Not at first. Requests to the workspace keep working through a grace period of up to 24 hours. Once it ends, Anthropic might refuse them. Successful API calls are therefore no proof that the bucket is healthy.

*Where does the unwritten data go?* Anthropic retries the writes for a limited time. It doesn't redirect the data to Anthropic-managed storage, and it deletes data that hasn't reached your bucket.

*How long until deletion?* The answer depends on the platform:

- On Claude Platform, Anthropic deletes the unwritten data about 72 hours after the request.
- On any other platform, deletion can happen as early as about a day after the request.

Both times count from the request that produced the data. A team on Claude Platform on AWS falls under the second case and shouldn't plan around the 72-hour figure.

*What to do:* Tell your Anthropic account team as soon as you notice the failure.

*If the failure is in the Transcript and Safety Case storage only:* On Claude Platform and Claude Platform on AWS, a failure of that storage alone doesn't block requests. You don't receive Transcripts (readable copies of prompts and responses) or Safety Cases there while Anthropic can't write to it.